Any termination and any restrictive covenant escalates automatically in one state of the sample jurisdiction table used by claude-for-legal's employment-legal plugin. The special rules that table gives for the state are a bar on non-competes, meal/rest break penalties, PAGA exposure, and final pay owed on the last day, or in 72 hours when an employee quits without notice. That state is California, and the plugin's `cold-start-interview` setup skill singles out its row as the one the user should double-check after the profile has been written.